Artifacts in Claude Code are live, interactive web pages that capture a session's work in progress and can be shared with a team. Anthropic announced the feature on June 18, 2026. An artifact updates itself as the session keeps working. Examples that Anthropic gave include pull request (PR) walkthroughs, system explainers, dashboards that a reader can filter and sort, and release checklists that fill themselves out as work gets done.